A bioinformatician converts each agent message to a string and searches it for words like "tool" to decide how to print it. The trick misfires whenever Claude's own prose contains those words.

The Python Claude Agent SDK offers classes for the job. She imports them from `claude_agent_sdk` and tests each message with `isinstance()`. For an `AssistantMessage`, she loops over `message.content` and checks for `TextBlock`, whose text is in `block.text`, or `ToolUseBlock`, whose tool name is in `block.name`.

```python
import asyncio
from claude_agent_sdk import query, AssistantMessage, ResultMessage, TextBlock, ToolUseBlock

async def main():
    async for message in query(prompt="Summarize this project"):
        if isinstance(message, AssistantMessage):
            for block in message.content:
                if isinstance(block, TextBlock):
                    print(f"Claude: {block.text}")
                elif isinstance(block, ToolUseBlock):
                    print(f"Tool call: {block.name}")
        if isinstance(message, ResultMessage):
            print(f"Finished: {message.subtype}")

asyncio.run(main())
```

Each `AssistantMessage` carries a single block.